**Worked example: one delegation in a Managed Agents session, from choice to report**

A coordinator named "Research lead" runs in a Claude Managed Agents (beta) multiagent session. Its job is to compare three vendors' public documentation. Its roster, the list of agents it may spawn, includes "Docs reader".

**Choosing.** The selection is based on each entry's `name` and `description`. The developer wrote this description for the coordinator's benefit: "Reads one vendor's documentation site and summarizes it. Give it the site, the questions to answer and an output path." It states the agent's strength and the inputs it expects.

**Checking web access.** The lead's `allowed_domains` holds `one.example`, `two.example` and `three.example`. The reader's list holds the same three. Since allow-lists intersect across the reader, every agent that called it and the coordinator's current settings, all three remain reachable through `web_search` and `web_fetch`. Had the lead put a domain in `blocked_domains`, the union rule would block it for the reader too. Had the reader allowed only `four.example`, its web tools would exist but return `url_not_allowed` on every call.

**Spawning.** Three readers are spawned, one per vendor. Each spawn returns immediately without results. The reports come in on subsequent coordinator turns.

**Skipping a delegation.** Fixing a typo in the final table stays with the lead. A single small step does not repay the round-trip and fresh briefing that a handoff costs.

**Scaling up.** Those three threads count toward the session's cap of 25 child threads even after they go idle. If the comparison later grows to many more vendors in the same session, the finished threads have to be archived to make room. The readers cannot split the work further through rosters of their own, since only one level of delegation is allowed.